A game-studio developer, Tunde, wants one saved revision of a small prototype that a teammate made with Claude. The prototype is spread across several files, and he would like them all in one bundle.

The Compliance API's Artifact version download handles this through the query parameter `multi_file_format=zip`. With it set, a version that has more than one file comes back as a ZIP archive of its files. `zip` is the parameter's only value.

```bash
curl "https://api.anthropic.com/v1/compliance/apps/code/artifacts/$ARTIFACT_ID/versions/$VERSION_ID?multi_file_format=zip" \
    -H 'anthropic-version: 2026-10-21' \
    -H "Authorization: Bearer $ANTHROPIC_COMPLIANCE_API_KEY"
```

There is one exception. A version of a Claude Doc or a Claude Sheet, meaning an Artifact whose `artifact_type` is `claude_docs` or `claude_sheets`, never comes back as a ZIP. Other versions can still arrive as a single file even with the parameter, so Tunde should check whether the file name in `Content-Disposition` ends in `.zip`.